**Test plan: edge cases for a Plugins API inventory job**

These cases exercise a nightly job that lists a Claude Enterprise organization's plugins and flags some for security review. `content_scan` is the served version's scan result, with a `status` and an `assessment`.

| # | Fixture | Expected behavior |
| --- | --- | --- |
| 1 | `updated_at` unchanged, `assessment` now `fail` | Flagged. A change to `content_scan` alone does not move `updated_at`, so the timestamp cannot be used to skip plugins. |
| 2 | `updated_at` unchanged, `latest_version_id` differs from last night | Noticed as a possible waiting version, stored but not yet served. |
| 3 | Plugin missing from the full list | Recorded as gone. Git synchronization and account deletion remove plugins with no event. |
| 4 | `assessment` is `unknown` | Flagged, like `fail`. |
| 5 | `assessment` is `warn` | Flagged. It may be a failed scan allowed in claude.ai; excluding `warn` accepts every such scan. |
| 6 | `status` is `errored`, `reason` is `null` | Flagged, though no `assessment` exists. Repeats every run while the compliance configuration that prevented the scan remains. |
| 7 | `content_scan` or its `assessment` is `null`, strict mode | Flagged, since no completed scan is reported. |
| 8 | Content scanning off, strict mode | Every plugin can be flagged by the test in case 7. |
| 9 | All scanned plugins in a response read `scan_unavailable` | Results might be unavailable. Scan tests are skipped for them this run, and it does not count as a scan change that triggers a new download. |
| 10 | One plugin reads `scan_unavailable`, others do not | Flagged. |
| 11 | A plugin reads `scan_unavailable` several runs in a row | Flagged. |

Cases 2, 3 and 11 depend on state saved from earlier runs, so their fixtures need more than one night of data.